**Q: Is there a Sonnet newer than 5.5? Need the exact string and the per-token rates.**

Yes, there is Claude Sonnet 5.6, and its model ID is `claude-sonnet-5-6`. Anthropic launched it on December 21, 2026 and described it as built for well-scoped coding, agent, and enterprise workloads. The launch rates, quoted per MTok (million tokens), were $2 USD for input and $10 USD for output. As a worked example, a job that sends three million input tokens to Claude Sonnet 5.6 and gets one million output tokens back comes to $6 plus $10, or $16 USD at those rates.